A buyer stops on Friday halfway through collecting supplier bids and starts a blank chat on Monday, hoping not to rebuild everything. Claude for Manufacturing, an unmaintained reference plugin in anthropics/claude-plugins-official, handles this with the private `Open work: <company>` page. Three blocks persist there between conversations: `## Dashboards` for dashboard URLs, `## Open inquiries` with one line per paused RFQ, and `## Sourcing events`, the supplier tracker. The files those blocks point to are stored with them:

```
inquiries/<customer-slug>-<rfq_reference>.intake.txt
sourcing/<event-id>/<supplier-slug>.bid.txt
decision.txt
```

These are the paused intake forms, the bid records and the selection record. The page works in Claude Code and Cowork alike whenever the artifact tools exist, so a new chat with no project and nothing attached picks up where the last one stopped. Its readable view shows references and states, never a price.